Editors at a recipe site are tired of pop-ups. Their Java publishing tool asks for approval on every tool call that its Claude Managed Agents session makes, because the developer could not tell which calls were actually waiting for an answer.

The tool-use event carries that information. Its `evaluatedPermission()` reports how the call's permission was evaluated, and the value `ASK` marks a call that has paused for the client's decision. In the Anthropic Java SDK, where Managed Agents is under `client.beta()`, wrap the constant in an `Optional` and compare with `.equals(...)`. The class `BetaManagedAgentsAgentEvaluatedPermission` is in the package `com.anthropic.models.beta.sessions.events`.

```java
import com.anthropic.models.beta.sessions.events.BetaManagedAgentsAgentEvaluatedPermission;
import java.util.Optional;

var ask = Optional.of(BetaManagedAgentsAgentEvaluatedPermission.ASK);

// inside the event loop
if (event.isAgentToolUse()) {
    var call = event.asAgentToolUse();
    if (call.evaluatedPermission().equals(ask)) {
        // show the pop-up, then send a tool confirmation event
    }
}
```

With this check, editors are prompted only for paused calls.